A developer portal has a question box backed by a database of articles. Every row holds a link, a headline and a body. The engineer's workaround glues these into a string such as "URL: ... HEADLINE: ... BODY: ..." before calling Claude from Go.

The Claude API's `search_result` block, which carries text that the application retrieved, has a separate place for each part. In the Anthropic Go SDK, `anthropic.SearchResultBlockParam` has these fields:

- `Source` is a string, such as the URL `"https://docs.example.com/auth"`.
- `Title` is a string, such as `"Authentication"`.
- `Content` holds the retrieved text as text blocks.
- `Citations` turns on citations for the block.

The link maps to `Source`, the headline to `Title` and the body to `Content`:

```go
anthropic.ContentBlockParamUnion{OfSearchResult: &anthropic.SearchResultBlockParam{
    Source:    "https://docs.example.com/auth",
    Title:     "Authentication",
    Content:   []anthropic.TextBlockParam{{Text: "Send the API key in the Authorization header."}},
    Citations: anthropic.CitationsConfigParam{Enabled: anthropic.Bool(true)},
}}
```